**Q: I thought `ClaudeSDKClient.query()` in the Python Agent SDK only took a plain string. Is there any way to build the prompt at the last moment, or send an image?**

The method is not limited to strings. `ClaudeSDKClient.query()` also accepts an async iterable of user message dicts, which lets you assemble the prompt at send time or include content blocks such as images. Write an async generator and pass the result of calling it, as in `await client.query(message_stream())`:

```python
import asyncio
from claude_agent_sdk import ClaudeSDKClient


async def message_stream():
    data = "Temperature: 25°C, Humidity: 60%"
    yield {
        "type": "user",
        "message": {"role": "user", "content": f"Analyze this sensor data: {data}"},
    }


async def main():
    async with ClaudeSDKClient() as client:
        await client.query(message_stream())
        async for message in client.receive_response():
            print(message)


asyncio.run(main())
```

Claude Code begins answering the first yielded message as soon as it arrives, so put everything Claude needs to read first into that one message.